**Q: Saw a system message with `"content": []` in a colleague's code. Bug?**

Probably intentional. On the Claude API, this message inside `messages` changes effort partway through a conversation:

```json
{"role": "system", "content": [], "output_config": {"effort": ...}}
```

The empty content array is part of the form. It replaces a top-level `effort` change, which would invalidate the cached messages. The feature is in beta and requires the `mid-conversation-output-config-2026-07-01` header. It is available on Claude Opus 5, Claude Opus 5.5, Claude Opus 5.6, Claude Sonnet 5.5, Claude Sonnet 5.6, Claude Fable 5.1, Claude Fable 5.2, Claude Mythos 5.1, Claude Mythos 5.2, and Claude Haiku 5.5, the last with thinking on only.